**Q: Suppose I run the privacy-legal plugin's PIA command and nothing triggers an assessment at all. Do I walk away empty-handed?**

You get a short written record. The pia-generation skill in Anthropic's claude-for-legal repository covers the case where no statutory trigger applies and the house trigger, meaning the team's own criteria in the config CLAUDE.md, isn't met either. Both conditions must hold. Claude is then told to respond:

> "Doesn't look like this needs a PIA. Here's a one-paragraph note for the file explaining why, in case anyone asks."

So in place of a full Privacy Impact Assessment (PIA), the output is a single paragraph that sets down the reasoning for not doing one.